Four editors at a small magazine plan each issue in a private group chat in Slack. Their technical assistant, Leila, tries to give that conversation a Claude Tag Bundle and gets an error back.

The cause is the kind of conversation. A Slack group direct message takes no Claude Tag Bundle, and the Attach Bundle endpoint in the Claude platform's beta organization API returns 400 when asked to attach one:

```
POST /v1/organizations/claude_tag/bundles/{bundle_id}/targets
```

Sending the same request again will not help, since the group direct message itself is the problem. Attach Bundle works with a Slack channel or a Slack workspace that is already set up. Leila can attach the Bundle to a channel for the editors, or to the workspace, which makes it usable in the workspace and in every channel in it.